An agent that sorts playtest bug reports for a game studio gets a "say what you're doing" reminder whenever it goes quiet. The first draft of the harness repeats the reminder indefinitely and strips it from the conversation once used. Both choices need changing for Claude Sonnet 5.5.

The harness should give up after two or three reminders when the turn stays quiet. Claude Sonnet 5.5 can read frequent harness text after tool results as a possible prompt injection, that is, malicious instructions arriving through content it reads, so a small counter has to cap the reminders.

Each reminder that was sent, as a turn-scoped system message (in beta), should also remain in the conversation history on later requests. Leaving it in place keeps the prompt cache and preserved thinking intact.